An Azure tenant ID and an organization ID, both sent to your Anthropic account team, are how one platform's user profile link gets set up. The tenant ID is that of your Foundry resource, and the organization ID identifies the Claude API organization where your user profiles are created. The account team confirms the link, and you wait for that confirmation. This is the first step for user profiles on Anthropic-hosted deployments of Claude in Microsoft Foundry.